# Decision guide: why an openshell-policy session has no worker

In the openshell-policy reference (anthropics/claude-quickstarts), the dispatcher starts a worker for a Claude Managed Agents session only after several checks. The *ceiling* is the signed maximum network access for a profile, or kind of agent, and OpenShell's prover compares policies with the base rules plus that ceiling. The state of the sandbox points to a likely cause.

| Observation | Cause |
|---|---|
| No sandbox exists and the session waits on its first tool call | `prepare` failed to prove base plus starting grants inside base plus ceiling. |
| A new sandbox was stopped | `verify-sandbox` failed on the policy that the gateway reported, which a gateway-wide policy or a provider may have added to. Making another sandbox would give the same outcome. |
| A sandbox was made, and a stop was recorded meanwhile | The dispatcher checks for stops again just before the worker starts. |
| An existing sandbox was kept, with no worker | The reuse or restart proof had no answer: the ceiling is not trusted, the prover said `unsupported`, `inconclusive`, `invalid_input` or `error`, or agentpolicy itself failed. |

Replacement is a separate outcome. On reuse or restart, `verify-sandbox` tests the current policy against the ceiling as it stands now, and the proof triggers replacement from a freshly proved starting policy only on `exceeds_boundary`, which has its own exit code, 4. Two conditions cause replacement before any proof: the sandbox was made for another profile or agent, or it has lost the base rules.

The second condition follows a stop, which empties the network rules. `agentpolicy resume` with the same scope lifts the stop, but the locked-down sandbox is not reused, and the session loses its own grants and its `/workspace`.